**Letting people enter data in an artifact without editing it**

Sometimes the owner of a Claude artifact wants colleagues to work with it, have their entries saved, and leave comments, while the artifact itself stays unchanged by them. The sharing level that provides exactly those three abilities and withholds editing is called Contributor. Enterprise users who were shared as an Editor but lack the Artifacts capability are capped at this level too.